There are two ways to trim roughly a third from a Claude Opus 5.5 coding agent at `medium` effort, and Anthropic found neither better than the other. One is a blend of `low` and `medium` effort with no delegation, which is the comparison to run first. The other, measured on an internal coding benchmark on Claude Managed Agents, saved 32% per attempt and gave up about 4 percentage points of pass rate, with a 95% interval of 1.3 to 7.1. It used a short delegation prompt and Claude Haiku 5.5 subagents.